Does a PHP developer have to tell the Claude API library which HTTP client to use? No. The Anthropic PHP SDK finds an installed client by itself, provided that the client implements the PSR-18 standard, which is what the SDK uses for HTTP. The choice still matters for streamed responses. One client gets its streaming configuration from the SDK with nothing more to set up, and for that reason it is the recommended one: Guzzle.